**Central policy for teams on a cloud provider**

Ingrid is a cloud architect whose developers run Claude Code through Amazon Bedrock. She emails configuration snippets to each new hire and wants one place to publish settings remotely.

For deployments on Amazon Bedrock, Google Cloud's Agent Platform, Microsoft Foundry and Claude Platform on AWS, a self-hosted Claude apps gateway provides the equivalent of server-managed settings. Clients signed in to the gateway fetch managed settings from it instead of from `api.anthropic.com`.

Ingrid should plan for a difference in failure behavior. At startup, a gateway client that can't reach the gateway exits with an error and doesn't fall back to cached settings, so an outage stops developers from starting Claude Code. The hourly background refresh during a session is fail-open on both channels, the gateway and `api.anthropic.com`.